A new install of the MCP tunnel stack in Claude Enterprise can replace a running one when it takes that install's name. To avoid this, don't touch an install already called `mcp-tunnel`, and pick a distinct name for the addition. Wherever a setup step or a later command says `mcp-tunnel`, write the new name, but do so solely when working on the new install. A suitable choice is `mcp-tunnel-3`.